**Are Datadog metrics on by default in a Claude Code self-hosted environment? If not, how do I turn them on?**

They're off. In Claude Code self-hosted environments (public beta on Team and Enterprise plans), Datadog operational metrics are an opt-in. Put this variable in the environment of the runner, the process that executes Claude Code cloud sessions on your hosts:

```
CLAUDE_CODE_BYOC_ENABLE_DATADOG=1
```

Among the telemetry settings, this is the only one that exists specifically for self-hosted environments. The others that affect session children, such as `DISABLE_TELEMETRY` and `DO_NOT_TRACK`, are the general Claude Code telemetry controls.